**Q: Why does the VPC Service Controls rule for Claude Tag's token exchange have to be open to everyone? Surely I can lock it to Claude.**

You can't narrow it that way. If your workload identity pool's project sits inside a VPC Service Controls perimeter that restricts `sts.googleapis.com`, a Claude Tag Google Cloud identity connection needs an ingress rule for the token exchange, and Google requires that rule to allow any identity (`ANY_IDENTITY`). As a result, anyone can send a token to any workload identity pool in that project. Sending a token doesn't get it accepted, though. The provider in each pool makes that decision, so the real filtering happens at the provider, not at the perimeter.